The metrics-review skill in Anthropic's Product Management plugin ends with a follow-up step once the review has been generated. Claude is told to ask whether any metric needs deeper investigation and to make three offers: to create a dashboard spec for ongoing monitoring, to draft experiment proposals for areas of concern, and to set up a metrics review template for recurring use.